**Status update to the CTO: our EFS decision arrived**

Anthropic has decided on our Claude Platform application for Enterprise Frontier Safeguards (EFS), the beta program we applied to in the Verification Portal.

**What the page shows.** It reads **You're approved** with a **Set up organizations** button. That combination means the EFS terms aren't open to our company. We had hoped for **Approved** with **Finish setup**, which leads directly into setup. A third wording, **Setup isn't open for this organization yet**, would have meant that the particular organization couldn't accept the terms. Our result and that third one share a next step for EFS, so I clicked **Contact support**.

**What we can still get.** The data retention exemption is available in Finish setup where Legacy zero data retention (Legacy ZDR) applies. It allows supported Covered Models, which otherwise require data retention, to run under Legacy ZDR. Our engineering organization fits: it has Legacy ZDR, it's for internal use, and HIPAA readiness is off. The sandbox organization has no Legacy ZDR, and the exemption won't turn it on.

**Decision needed before setup.** Our invoice-tagging product serves outside customers, so the exemption doesn't cover it. There are two routes to supported Covered Models under Legacy ZDR for it:

1. Accept separate terms, which the portal offers after approval once an organization is set to **Customer use**.
2. Ask our account team or Anthropic support for the same access without those terms.

The second route requires that the company have no promptable offering, meaning a product where outsiders prompt the model and get open-ended responses. We have none today. A company that has one is limited to the separate terms and may give the access only to eligible customers. I'm holding Finish setup until you choose.